A helical de novo design may look more hydrophobic than any reference protein by sequence while its hydrophobic surface stays within the reference range. Alanine often explains the mismatch: such designs tend to be rich in it, and the Kyte–Doolittle scale behind GRAVY and the 7-residue window scores it as hydrophobic, whereas the surface descriptors leave it out. The recommended response is to show both numbers, identify the residues responsible for the sequence value, and defer to a solubility assay or dedicated aggregation predictor. This guidance is from Anthropic's binder-gauntlet back-tests page in anthropics/life-sciences.